**How do I get Claude to make a slide deck from Python?**

*A complete call would help. I've heard a PowerPoint Skill exists but have never used one.*

Use Anthropic's pre-built `pptx` Agent Skill. With the Anthropic Python SDK, name the Skill in `container` and add the code execution tool to `tools`, because Skills run in the code execution environment. This request uses `claude-opus-5-6`:

```python
client = anthropic.Anthropic()

response = client.messages.create(
    model="claude-opus-5-6",
    max_tokens=4096,
    container={
        "skills": [{"type": "anthropic", "skill_id": "pptx", "version": "latest"}]
    },
    messages=[
        {"role": "user", "content": "Create a presentation about renewable energy"}
    ],
    tools=[{"type": "code_execution_20250825", "name": "code_execution"}],
)
```

The `type` and `skill_id` fields are required, and `version` is optional. The response carries a `file_id` for the created presentation, which you download through the Files API.